**Seeing archived project tag keys**

By default, listing an organization's project tag keys through the Claude Admin API skips any key that has been archived. To get archived keys in the list as well, a caller of List Project Tag Keys (beta, for eligible Claude Enterprise organizations) sets the optional boolean query parameter `include_archived` to `true`, overriding its `false` default.

```bash
curl "https://api.anthropic.com/v1/organizations/apps/project_tag_keys?include_archived=true" \
    -H 'anthropic-version: 2026-10-21' \
    -H 'anthropic-beta: ce-project-tags-2026-10-09' \
    -H "Authorization: Bearer $ANTHROPIC_API_KEY"
```